If one connected tool, such as email or chat, cannot be reached during a search, the user should still see what the working tools found and should be told about the gap. Claude's instruction is to show those findings, then append a note identifying which sources it couldn't reach and making clear that everything above came only from the sources that succeeded. The rule appears in the search skill of the enterprise-search plugin, part of Anthropic's anthropics/knowledge-work-plugins repository on GitHub.